**Decision guide: has the model×effort walk finished?**

In an eval-driven search to cut the cost of a Claude-powered app, the model×effort walk moves through cells, where each cell pairs a Claude model with an effort level. The incumbent is the best configuration found so far. An unprobed cell is one you have not yet run on the eval, so its cost is a projection.

**Does any unprobed cell project under the incumbent's cost?** If so, the stopping condition is not met.

**Is the extension trigger quiet?** This is the walk's condition for extending the search. It must also be quiet before the walk ends.

**No cheaper projection, and a quiet trigger?** The walk has stopped itself, and the incumbent is the answer.

**Tempted to run one more cell "to be sure"?** Don't. If you want information from outside the walk, the sanctioned purchase is the declared quality-reference cell.

**Does the incumbent rely on lowered effort?** Check how that cut was justified. It needs aggregate non-inferiority over multiple eval runs, meaning overall quality that is no worse. Reading individual cases never suffices.

**What ends the whole search?** The joint confirm does: the confirming evaluation of the combined configuration against its gates, the pass criteria. A pass means you ship. A failure means you honestly report the best gated configuration, and you do not start a fresh search on the confirm data.